"Reducing cost and improving performance with Claude Platform" is an Anthropic article written by Lance Martin and published on September 8, 2026. It reports that many applications on Claude Platform can lower their costs while giving up no performance, and it names three fixes: maximize the prompt cache hit rate, remove anti-patterns from prompts when upgrading to frontier Claude models, and calibrate effort to the task. Anthropic placed this guidance in the claude-api skill, which developers use in Claude Code.